A product designer has finished the Mac setup that her engineer described and now wants Claude to walk through the sign-up screens of their iPhone app. She isn't sure where to type the request or how to word it.

To test an iOS app from Projects, she opens the **Code** tab in Claude Desktop (v19.28495.0 or later), selects **Projects** in the sidebar, and opens or creates a project. Claude works in the cloud there by default, so her message should say what to test and tell Claude to use Remote Control, the feature that lets it work on her Mac:

```text
Using Remote Control on my Mac, build the app and run it in the simulator to check the onboarding flow.
```

If Claude asks to work in the app's folder, she allows it. The iOS Simulator pane that shows the app is in public beta on macOS, and Team and Enterprise organizations must have Remote Control on.